Neither current success nor a trusted owner excuses certain Claude API calls from leaving a `limited` sandbox in Claude Managed Agents (beta). Adding an organization to your trusted list lets its keys work in your sandboxes, yet these calls must still be moved, whoever owns the key. They are the ones documented under "Calls that fail with a key from any organization". Put them on your list of calls to move, next to every call that uses another organization's key.